**Worked example: building and reviewing a financial model in Claude Sheets**

Suppose an analyst needs a financial model that colleagues will review. With Claude Sheets, which the Claude changelog files under Artifacts, the analyst starts in an ordinary chat and asks Claude for the model. The result is a spreadsheet with tabs and formulas, and it stays open to edits from the analyst, the team and Claude.

*Testing assumptions.* The analyst wants to see how the results change under different scenarios. Dynamic sheets serve this purpose, since they let a user test scenarios in a model by moving sliders. When one figure looks surprising, the same feature lets the analyst trace that number back to the formula behind it.

*Adding a chart.* Next the analyst wants a picture of the results. Custom visuals work from a description: the analyst describes the chart, and it appears right on the spreadsheet grid.

*Bringing in a reviewer.* By now the sheet is large, and a teammate who did not build it has to understand it. That teammate can use a walkthrough, which is a step-by-step tour of a large sheet given by Claude. Because the sheet is shared, the teammate can then make changes to it as well, with or without asking Claude for further edits.